**What comes back after a rule is archived**

After a federation rule is archived successfully through the Claude API, the 200 response contains the rule itself. A client can read `archived_at` and `archived_by_actor_id`, along with `name`, `description`, `issuer_id`, `issuer_name`, `oauth_scope`, `token_lifetime_seconds`, `applies_to_all_workspaces`, `attributes`, `match` and `target`. Two fields identify the object:

```json
{
  "id": "fdrl_01SDCCSbTxrXDpWc1phhtcfK",
  "type": "federation_rule"
}
```

That response body is the `FederationRule` object, the return value of the Archive Federation Rule endpoint.